Each time Sofia edits the prompt that turns customer emails into ticket summaries, she pastes in two favorite samples, likes the output, and ships it. Then an unusual email produces a poor summary. The Evaluation tool for Claude prompts addresses this gap. As described in the evaluation run of the Claude Cookbook guide "Retrieval augmented generation" (July 2, 2024), where it was mentioned as having beta status, the tool helps in three ways. It helps identify edge cases where a prompt might not work well. It lets her rate individual results to assess performance. It also lets her review results across test cases to check consistency. Sofia would put typical and unusual emails into her test cases, rate each summary, compare across the set, and refine the prompt to build a more robust application.